In the quote-build skill of Anthropic's Claude for Manufacturing plugin, a placeholder rate counts as a rate and prices the job. A placeholder is a rate that the plant recorded at onboarding in the `## Plant context` block, marked as a placeholder along with its assumption. Every line it touches, and the cost sheet as a whole, is labelled "placeholder rate — not confirmed". The placeholder goes on the assumptions list by name, and the gaps list names it without ever giving its value. Any rate that the model supplies itself, from a benchmark or a lookup, is still refused.